**Q: I'm building a Cowork plugin and want to see one that uses more than skills. Does Anthropic have a template with agents and hooks in it?**

Yes. Anthropic's knowledge-work-plugins repository has a plugin called cowork-plugin-management, and its create-cowork-plugin skill comes with a reference file, `example-plugins.md`. The most complete of the three templates in that file is `engineering-workflow`, labeled the full-featured plugin. Besides its skills, it has an agent in `agents/ticket-analyzer.md`, hooks in `hooks/hooks.json`, a `CONNECTORS.md` file that documents the tools it can connect to, and an `.mcp.json` file that declares its MCP servers. These files sit as follows (the skills folder and other files are omitted here):

```
engineering-workflow/
├── agents/
│   └── ticket-analyzer.md
├── hooks/
│   └── hooks.json
├── .mcp.json
└── CONNECTORS.md
```